**Linked the wrong bill to a transaction. Can the TRES skill undo it?**

Yes, if you ask. The `tres-invoice-bill-matching` skill in the TRES Finance plugin for Claude Code lists the TRES `manualUnmatchSubtransactions` mutation as its operation for undoing a match, and it specifies that this is done on the user's request. The match being reversed is the link that the `matchApAr` mutation creates between a ledger sub-transaction and an ERP invoice or bill. Because unmatching is a mutation, the skill's general rule also covers it: Claude is told never to run a mutation without an explicit "yes" from the user.